A product manager at a twelve-person startup leaves every weekly call with a page of half-sentences and no clear record of who agreed to do what. She wants software that turns the talk itself into something the team can act on. Circleback is a meeting intelligence platform built for this purpose, and it runs on Claude. Anthropic profiles it in a Claude Platform customer case study titled "Circleback transforms meetings into structured insights with Claude." Circleback takes meeting conversations and converts them into structured, actionable insights. Its stated aims are to help teams get more value from meetings, save them hours, and eliminate information silos, meaning knowledge trapped where only one group can reach it.